A finance analyst at a logistics firm, Tomás, has a request on his desk. The developers want quicker responses from Claude, and he remembers turning down the same idea before because the faster option cost too much. He needs current numbers before he answers.

The option is fast mode, which runs Claude Opus 4.8 at 2.5 times its normal speed. When Anthropic announced it on May 28, 2026, the price was $10 per million input tokens and $50 per million output tokens. Anthropic described this as three times less expensive than fast mode on earlier models, or a third of the cost.

Tomás can estimate from those rates. A month with 20 million input tokens and 4 million output tokens would come to $200 plus $200, or $400. He also notes that fast mode for Opus 4.8 was then a research preview, only on the Claude API.